**I ran the same prompt through Claude a few times and the details didn't match. Is that telling me something?**

It may be. Inconsistencies across outputs could indicate hallucinations, meaning text that is factually incorrect or inconsistent with the given context. You have informally performed Best-of-N verification: running Claude through the same prompt multiple times and comparing the results. If you ask for a figure from a report and the runs return different numbers, that figure deserves a check against the report. A mismatch is a possible indicator and does not prove that a hallucination occurred. To use the technique deliberately, keep the prompt the same on every run and look for points where the outputs disagree. Validate critical information regardless, especially for high-stakes decisions.